**Q: My understanding is that Claude Managed Agents is always a hosted service, with Anthropic keeping the sessions. Still accurate?**

That stopped being the only option on November 12, 2026, when Anthropic launched self-hosted Claude Managed Agents. In that setup, your organization runs the complete Managed Agents service on its own infrastructure, which goes further than running self-hosted sandboxes alone. Agents, sessions, and session history are stored on your infrastructure too.

Model calls were handled differently. The self-hosted server sent model requests out to a provider that your organization chose, and Anthropic was the default provider. Access at launch was by request through your Anthropic account team.